**What's the difference between `application` and `client` in an Inference hooks request? They sound like synonyms.**

They answer two separate questions inside the `source` object of the prompt frame, which tells your AI security server where the request came from. `application` names the Claude product, and `client` names the kind of app:

```json
{
  "application": "claude-ai",
  "client": "web"
}
```

Here the product is `claude-ai` and the kind of app is `web`. A rule about which Claude product is involved should read `source.application`, while a rule about the type of app in use should read `source.client`. The prompt frame is the JSON body Anthropic sends before inference starts, and Inference hooks are available only to Claude Enterprise organizations.